A robotics-kit maker lets hobbyists upload control scripts, which an agent runs to check for errors. The company's internal release agent already has workers, and reusing that setup for the hobbyist scripts looks like the quickest route.

Uploaded scripts are untrusted code, and the release tooling sits on the other side of a trust boundary, the line between workloads that must not affect each other. For Claude Managed Agents self-hosted sandboxes, the rule for untrusted code is one workspace plus one environment per trust boundary. Anthropic cannot sandbox tool execution inside your container, so this separation is yours to build.

In a new workspace, create a dedicated environment with the Python SDK:

```python
environment = client.beta.environments.create(
    name="hobbyist-scripts", config={"type": "self_hosted"}
)
```

Generate its environment key in the Console, run separate workers with that key, and point script-checking sessions at its `environment_id`. Each key covers one environment's work queue only.